`403` and `503` mean different things when `POST /v1/user_profiles/{id}` on the Claude API, sent with the `platform-efs-attestation-2026-11-05` beta, marks a customer as eligible for zero data retention (ZDR). A `403` says either that the credential lacks the developer role or higher, or that your organization can't mark customers. In the second case, check that you accepted the Platform Zero Data Retention terms and that the credential belongs to the organization serving those customers. A `503` says Anthropic couldn't check your access, so try again.